**Q: Rootly MCP server auth: it takes an API token as well as OAuth, right?**

Yes. The Rootly MCP server, which gives clients such as Claude, Cursor, Windsurf and Gemini access to the Rootly incident management platform, supports two ways to authenticate. One is OAuth2 login, and the other is API token auth. Rootly's listing in the Claude marketplace puts it this way: "It supports OAuth2 login or API token auth." The two are presented as alternatives, so a team connecting an agent to Rootly can sign in through OAuth2 or supply an API token.